**Following the Claude Platform on AWS setup, I ran `aws iam enable-outbound-web-identity-federation` and the CLI printed `[ERROR] (FeatureEnabled) ... already enabled`. Is that a failure?**

No. Despite the `[ERROR]` prefix, that response means outbound web identity federation is already on for your AWS account, and you can move on. It's the STS capability that the Claude Platform on AWS gateway depends on, and it gets enabled once per AWS account:

```bash
aws iam enable-outbound-web-identity-federation
```

To confirm the setting, run the companion command, which also returns your account's issuer URL:

```bash
aws iam get-outbound-web-identity-federation-info
```

If you use Claude Platform on AWS from more than one AWS account, each account needs the enable step.